Stopgaps such as buying larger machines, parallelizing processes or restarting a service gave far less breathing room than they had a year before, while rebuilding a service outright had also become much quicker and was more sustainable once code writing stopped being the bottleneck. From that argument comes the advice to always plan for the exponential, along with a prediction: as agent-running teams produce more pull requests and tests, horizontally scaled test selection will become the industry standard. Both are the views of Sachin Malhotra, drawn from scaling Anthropic's test impact analysis service and published in September 2026.